# Decision Guide: Does Your Task Suit an Evaluator-Optimizer Loop?

The evaluator-optimizer workflow is a Claude Cookbook agent pattern from December 19, 2024. One LLM call drafts an answer, a separate LLM call critiques it, and the cycle repeats with the critique fed back in. Four questions help decide whether a task belongs in this pattern.

**1. Can you state what a good answer is?** The workflow works especially well with clear evaluation criteria. If you can list the criteria, you can give them to the evaluating call.

**2. Is a revised answer worth more than a first draft?** The second condition is value from iterative refinement.

**3. Does feedback make the LLM's answers better in a way you can show?** Demonstrable improvement after feedback is the first sign of a good fit.

**4. Can the LLM write useful feedback on its own?** The second sign is that the model can supply meaningful feedback itself, since an LLM call fills the evaluator role.

## A task that meets the conditions

The recipe's Python example is an iterative coding loop: implement a stack whose `push(x)`, `pop()` and `getMin()` all run in O(1) time. The criteria were written down as code correctness, time complexity, and style and best practices.

In the published run, whose model the recipe does not name, the first attempt had a correct and efficient algorithm but still received NEEDS_IMPROVEMENT. The evaluator pointed to error handling, type hints, missing docstrings and unvalidated input types. The next attempt raised exceptions on an empty stack, added type hints and docstrings, and checked that pushed values were integers. That run shows both signs at once: the feedback was specific, and the second draft responded to it.